When someone opens Claude's message box expecting to pick between chatting and delegating a multi-step task, and finds no such choice, four causes are worth checking, though the list may not be complete. The account may now handle both kinds of work in one conversation. Incognito may be on. The organization may have disabled the feature. On a Team or Enterprise plan, cloud sessions for web and mobile may be off for this person. Any of these hides the **Chat** and **Cowork** options that the legacy Claude Cowork setup normally displays.